**Q: I've used Claude for a long time and have my skills and app connections set up. My understanding is that those come along into Claude Duet. Is that correct?**

Yes, that's correct. Claude Duet, the app with Claude as a proactive agent that Anthropic opened as a research preview on October 21, 2026, carries over three things from your Claude account: your memory, your skills, and your connected apps. The skills and connections you asked about are both on that list, and memory comes with them. The connected apps matter for what the agent does, since Claude can take action in the apps you've connected when working in Claude Duet.